**Container has `ANTHROPIC_API_KEY`, `ANTHROPIC_AUTH_TOKEN` and a profile on disk. No credential in code. Who wins?**

The API key. For the Anthropic SDKs on API version `2026-10-21`, the C# v13 client, the Go v2 client and Java v3's `fromEnv()` take the first of these that is set:

1. `ANTHROPIC_API_KEY`
2. `ANTHROPIC_AUTH_TOKEN`
3. `ANTHROPIC_PROFILE`
4. The workload identity federation variables
5. The active profile on disk

Since both of the first two are set in your container, you will also see a single warning: on stderr in C#, logged by the SDK in Go, and on `System.err` in Java. This search runs only when the code passes no credential. To use the token, pass it in code or unset the key.